Luis joined a pet supply company as a junior marketer last week. His manager has added a Merchant Center plugin to Claude and told him to try it, but he doesn't yet know what operations it offers, how to choose which account he is working in, or how files fit into the process.

The plugin is Google Merchant Center by Markifact, from the Claude marketplace, and it includes a skill for newcomers named `getting-started`. Its stated purpose is onboarding and guidance on the plugin's workflow. It teaches three things Luis is missing: how to discover and run marketing operations with the Markifact plugin, how to select connections and accounts, and how to work with files. He can turn to it on his first day, or later whenever he is unsure how the workflow goes.